A first draft from an AI tool like Claude may miss tasks, lack detail about verification, or fail to match a field's norms. The author fixes this with follow-up prompts, for example adding that the VP of Clinical Development also reviewed the trial data summaries, or specifying that corrections concerned trial phase classifications and not the underlying data. Checking the draft for accuracy and improving it this way is the second step, review and refine, in creating an AI diligence statement, the disclosure of AI's role in a project.